# Call Types in the Common Room Call-Prep Skill

The Common Room plugin is a partner-built plugin in Anthropic's knowledge-work-plugins GitHub repository. It connects Claude to Common Room's MCP server and supplies ten skills for common sales rep workflows. One of them, call-prep, includes a reference file named `call-types-guide.md`, which states a goal and preparation steps for six kinds of call: Discovery, Demo, Expansion, Renewal/Retention, QBR (Quarterly Business Review) and Save/Risk.

## Working out the call type

A user may ask for call preparation without saying what sort of call is coming. The guide tells Claude to infer the type from context in that case:

| Context | Inferred call type |
|---|---|
| Trial plus early signals | Discovery/Demo |
| Active CRM opportunity | Demo/Evaluation/Negotiation |
| Existing customer plus renewal date | Renewal/QBR |
| Expansion signals | Expansion |
| Support tickets plus declining usage | Save call |

The table applies only when the user has not specified the type.

## The Discovery call

Discovery is the first type the guide describes. Its goal is to understand the prospect's pain, context and fit. Preparation begins with identifying which signals triggered the meeting, and open-ended questions are then written and tied to those signals. The guide also calls for a hypothesis about the prospect's primary use case, formed from Spark persona and activity data. Spark is one of the research sources, along with RoomieAI, that the plugin's outputs draw on.

Discovery talking points follow a three-part structure that the guide writes as "Signal -> question -> how you might help." Each point opens with something observed about the prospect, moves to a question about it, and reaches the seller's possible help last.